**Why are Claude's answers about my research so bland?**

Probably because Claude doesn't know enough about what you do. AIs, Claude included, tend to produce generic answers unless they have context about your work. Context here means what Claude reads before replying: your message, the rest of the chat and any attached files.

That is why Claude Academy's AI Fluency for Scientists (beta) course treats giving the AI the right context as a key AI fluency skill. In its literature-review exercise, for instance, you add your role and research area to a request for sources on how people have used AI, because that information about your work lets Claude be more helpful than the bare request does.